**Default workspace: whose requests its retention setting covers**

In the Claude Console, the default workspace is where requests land when an app lets someone sign in with a Console account and pick no workspace. Turning on 30-day retention for the default workspace therefore applies to those sign-ins as well. An organization with legacy zero data retention (Legacy ZDR) that enables 30-day retention in order to use Covered Models, such as Claude Fable 5.2, can leave those requests unretained by enabling the setting on another workspace.